**Q: I always use `npx` with `@latest` so users get fixes. The Claude plugin directory's validator says it can't confirm which code runs. What does it want?**

It wants an exact version. `npx` is a package launcher, meaning a command that downloads a package and runs it. `bunx`, `pnpm dlx`, `yarn dlx`, `uvx`, `pipx run`, and `uv run` count too. Each package that a launcher runs must be pinned, so `@latest` and version ranges are out:

```bash
npx -y <package>@1.2.3
```

Python has a stricter rule. Start the code with `uv run` from a lockfile, because a PyPI version such as `uvx <package>==1.2.3` isn't accepted. Breaking these rules blocks validation with **Can’t confirm which code runs** or **Can’t confirm which Python code runs**. Running npm or PyPI packages is open to organizations with Verified status.